**From browser, phone, desktop or terminal**

To launch Claude Code work on infrastructure that Anthropic manages, a user at the command line can run:

```
claude --cloud
```

The same kind of session can be opened in other places too. On the web the address is claude.ai/code, in the Claude mobile app the starting point is the Code tab, and the desktop app is a further option. Each of these routes starts what Anthropic calls a Claude Code cloud session.